**An allowed tool call is still refused**

Marcus runs a nightly report agent with nobody watching. His own check approves each tool call before it runs, so he never wrote a callback for permission questions. One night a call that his check had allowed was refused.

A change in version 0.3.323 of the Claude Agent SDK for TypeScript explains one way this happens. It concerns the case in which a `PreToolUse` hook, a hook on the event before a tool call, allowed the call, and the tool's permission check then failed with an error. Since that release, the call goes to `canUseTool`, the permission callback. When there is no callback, the call is refused.

If Marcus wants to decide these cases himself, he supplies a `canUseTool` callback. Without one, he should expect a refusal whenever that check errors.